**Prompt engineering is our product. Whose bucket should we pick?**

We're deciding how to set up Enterprise Frontier Safeguards (EFS) for a new customer who has no preference about storage. What we care about is that they don't get our prompts.

**Answer:** Hold the bucket yourself. With a customer's own bucket, your prompts are stored encrypted as Sealed Safety Data that their team can't read, but that isn't the whole picture. Their team can read Safety Cases and Transcripts (readable copies of prompts and responses), which show part of that text, including what you add to user messages. If they also send requests, they might infer your system prompt, tool definitions, and tool results. A customer-owned bucket suits customers who need safety data in their cloud account or need to revoke their key.